**Decision guide: how Nomura Research Institute chose a model for Japanese document review**

Nomura Research Institute (NRI), a consulting and IT solutions firm in Japan, needed a model for a system that reviews specialized terminology in Japanese business documentation. Anthropic's case study on NRI describes the choice, which can be read as four decisions.

**One model or several candidates?** When building AI solutions for clients, NRI evaluates multiple AI models to find the best fit for each specific task.

**Standard benchmarks or custom tests?** NRI develops its own tests, based on real Japanese business operations, instead of using standard industry benchmarks. The aim is to assess performance in practical settings. Claude 3.5 Sonnet achieved top performance in NRI's internal benchmarks, according to the case study.

**Which abilities matter for the task?** Two stood out. The first was instruction following. Yuki Kitamura, promotion leader in NRI's AI Center of Excellence (AI-CoE), said without naming a model version: "What surprised us was how Claude could understand and follow complex instructions where other AI models had more trouble." The second was language. Anthropic's case study credits Claude's comprehension of Japanese language nuances for making it the optimal choice for a review system in which accurate understanding of context and business requirements is essential.

**What was selected?** The evaluation led NRI to Claude in Amazon Bedrock. The firm uses it to automate complex Japanese document analysis for clients in finance, manufacturing and distribution.